The export request specification is a document that the `onboarding` skill of Anthropic's Claude for Manufacturing plugin tells Claude to produce when a plant's scheduled exports do not exist yet. The skill treats that situation as common and not a dead end. The specification must be complete enough for the plant's IT team to implement without a follow-up call. It lists exact fields with types and units, file format and encoding, naming convention, landing path, cadence, the window each file covers, and what to do about late or corrected records.